Patrons of a public library describe a mood, such as "something funny set at sea," and a Claude-powered kiosk prints a paragraph of suggestions. The developer wants the kiosk to show only titles from the catalog and to qualify as non-promptable, which on Claude Platform takes limits enforced by the product.

The fitting guardrail is to return the library's own data instead of free text. With structured outputs, Claude returns values that fit a schema, and the kiosk's code looks those values up. Here the values are catalog IDs, and the patron sees the title, cover, and shelf location stored in the library's database.

The schema's contents matter. An open text field in the schema isn't a limit, so a field such as "why you'll like it," which Claude fills with its own sentences, doesn't count as restricting output.